Getting the Anthropic PHP SDK to retry refused Claude beta messages calls involves one setting at client level and one at conversation level. At client level the fallback model, spelled as that provider's model ID, is wrapped in middleware. At conversation level a state object is passed along:

```php
use Anthropic\Lib\Middleware\BetaFallbackState;
use Anthropic\Lib\Middleware\RefusalFallbackMiddleware;

$clientOptions = ['middleware' => [new RefusalFallbackMiddleware([['model' => 'claude-opus-4-8']])]];

$state = new BetaFallbackState();
$conversationOptions = ['fallbackState' => $state];
```

Each array is passed as `requestOptions`. This setup serves providers without server-side fallbacks, excluding `MantleClient` and `Foundry\Client`, which require a custom retry.